**We'd like our platform team to have different Claude Code rules from the app developers. Can one managed settings file handle both groups?**

A single file can't. A managed settings file or an MDM profile gives one policy to everyone it reaches. With those mechanisms, you give a group a different policy by deploying a different file or profile to that group.

Two other options exist. On an Enterprise plan, server-managed settings, which Claude Code fetches instead of reading from the device, can give each group its own configuration. A self-hosted Claude apps gateway delivers managed settings per IdP (identity provider) group.